A marketing-operations agent has two slow tools. `export_campaign_stats` returns a report, and `find_integrations` returns `tool_reference` blocks. The developer wants one wrapper that replies "working on it" to both and delivers the output afterward.

The wrapper suits only the first tool. Async tools on the Claude Messages API let an application answer a call with a running result (`status: "running"`) and follow up with late results under the same `tool_use_id`. Both kinds accept the same `content` as any `tool_result` block, with one difference: they can't contain `tool_reference` blocks.

For `find_integrations`, the application waits until the tool has finished and sends the `tool_reference` blocks in one final result as the call's first result. Nothing in a tool's definition marks it as async, so the wrapper can make this choice call by call and keep the campaign export running in the background.